# Licenses of the PDF tools in Anthropic's PDF skill, compared

The advanced reference for the PDF skill, `skills/pdf/REFERENCE.md` in Anthropic's anthropics/skills GitHub repository, closes with a license list for eight libraries and tools. Grouped by license, the entries as the reference gives them are these:

| License | Libraries and tools |
|---|---|
| BSD License | pypdf, reportlab |
| MIT License | pdfplumber, pdf-lib |
| Apache License | qpdf, pdfjs-dist |
| Apache/BSD License | pypdfium2 |
| GPL-2 License | poppler-utils |

Three licenses each cover a pair of entries. The BSD License applies to two Python libraries: pypdf, which the reference uses to read, merge and crop files, and reportlab, which it uses to build reports with tables. The MIT License covers pdfplumber, the Python library recommended for structured data and tables, and pdf-lib, a JavaScript library for creating and modifying PDF documents. The Apache License is listed for the qpdf command-line tool and for pdfjs-dist.

Two entries stand alone. The Python library pypdfium2, a binding for PDFium (Chromium's PDF library), is the only one with a combined label, the Apache/BSD License. The poppler-utils package is listed under the GPL-2 License, and no other entry in the list carries a GPL license.

Among the four Python libraries, then, the list shows BSD twice (pypdf and reportlab), MIT once (pdfplumber) and Apache/BSD once (pypdfium2). The similarly named pdf-lib and pdfjs-dist differ from each other, with MIT for the first and Apache for the second.